**Q: I learn best from concrete samples. Is there an example of a realistic name and URL for a federation issuer in the Claude API?**

Anthropic's sample response for the Get Federation Issuer endpoint shows an issuer named `github-actions` whose `issuer_url` is `https://token.actions.githubusercontent.com`. This excerpt shows both fields next to the ID:

```json
{
  "id": "fdis_01SDCCSbTxrXDpWc1phhtcfK",
  "issuer_url": "https://token.actions.githubusercontent.com",
  "name": "github-actions"
}
```

A federation issuer is a registered external OIDC identity provider, and its `issuer_url` must equal the JWT `iss` claim exactly. To view your own, call `GET /v1/organizations/federation_issuers/{federation_issuer_id}` with an `org:admin` OAuth access token, not an Admin API key.